**Zoom Cobrowse SDK: can I hide elements by class or ID instead of tagging each one in the HTML?**

Yes, through masking by CSS selector. Masking hides sensitive information from agents, and the selector form is configured by passing `masking: { selectors: [ ... ] }` to the `ZoomCobrowse` constructor. The example in the Cobrowse SDK features reference of the partner-built Zoom plugin for Claude mixes three selector types in one array:

```javascript
const cobrowse = new ZoomCobrowse({
  sdkKey: SDK_KEY,
  token: token,
  masking: {
    selectors: [
      '.sensitive-data',
      '#credit-card-field',
      '[data-private]'
    ]
  }
});
```

Here `.sensitive-data` is a class selector, `#credit-card-field` is an ID selector, and `[data-private]` is an attribute selector. Each one is written as a string in the `selectors` array.